Some of the speed ideas for a bug-report triage tool on the Claude API would raise the price of every triaged ticket. The engineering manager funded the testing but never said whether a ticket may cost more, and the developer is tempted to time those ideas anyway.

In a measured latency search, the Claude API method for weighing many changes on an eval, such ideas are called paid levers. They are measured only when someone has named a cost limit per task or said that speed is wanted at any price. Neither happened here, so the developer prices each paid lever, describes it, and marks it "not tried: above your cost limit". Pairings that could stay within the limit are the exception and can still be measured. A larger model or a higher effort level also counts as paid, but it gets a quick first pass and is judged on its measured cost.